**Confirming that a memory store was deleted on Amazon Bedrock**

After sending a DELETE request for a memory store through the Claude API on Amazon Bedrock, a caller can tell that the removal happened by looking at the response. The beta Delete a Memory Store endpoint answers with a confirmation object stating that the `memory_store` is deleted, a step that cannot be reversed. The type name of that confirmation object is `BetaManagedAgentsDeletedMemoryStore`.